SEP-2085 (created 2025-12-05, Final) defines when the succession process for a Model Context Protocol (MCP) Lead Maintainer begins. If a Lead Maintainer leaves the role for any reason, that person's written notice starts the process. When the Lead Maintainer is unable to provide notice, the process starts instead on a determination that the person is unable to continue serving. Either the remaining Lead Maintainer or Lead Maintainers, or the Core Maintainers, can make that determination. The SEP is a historical record and does not reflect later changes.